**I thought the VideoDB connector for Claude was only for finished video files. It can't do anything with a live feed, can it?**

It can. The VideoDB connector for Claude monitors and searches live video by connecting RTSP feeds, RTSP being a protocol for streaming live video. A connected feed gets continuous analysis and indexing, and you can search the recorded moments. The connector also sends event alerts to a webhook, a URL that receives notifications. You configure that webhook yourself. The Claude marketplace listing files all of this under "Monitor and search live video."